Why does every Claude model name in a food-truck ordering app start with `us.`? A developer who inherited the code on Amazon Bedrock's `bedrock-runtime` endpoint assumes that the two letters are a team naming habit and considers trimming them.

They are a routing instruction. AWS routes Claude requests through cross-region inference (CRIS), and the prefix of the inference profile ID sets where a request goes. Anthropic's model table uses five prefixes: `global`, `us`, `eu`, `jp` and `au`. Removing the prefix leaves a base model ID, which fails with HTTP 400 in most regions.

Swapping one prefix for another needs a check, because each model takes its own set. Claude Haiku 5.5 is listed with all five, while Claude Sonnet 5.6 has `global` and `us` only. AWS adds prefixes over a model's life, so its Anthropic model cards can show something different from Anthropic's table.